**Does `maxLength` cap string length in Claude structured outputs?**

*My schema sets `maxLength` on a summary field and the request went through with no error. So I can drop my own length check, right?*

Keep the check. The Claude API accepts `minLength` and `maxLength` in a structured outputs schema, but it doesn't enforce either one. A successful request only shows that the keyword was tolerated. Take this field:

```json
{ "type": "string", "maxLength": 200 }
```

The API doesn't hold the returned string to 200 characters, so measure its length in your application code after parsing. This differs from numerical constraints like `maximum`, which are rejected outright with a 400 error. Some rules differ on Claude 5.5 and earlier models.